**Sprints, boards and epics in the Canopy specification**

Canopy is a JIRA-like project management application described in `prompts/canopy/BUILD_PLAN.md`, a file in Anthropic's GitHub repository anthropics/riv2025-long-horizon-coding-agent-demo. The repository was built for the AWS re:Invent 2025 demo and is now archived and no longer maintained. The file is a project specification that details both Canopy's core functionality and its aesthetic guidelines.

A sprint in Canopy begins as a record with a name, a goal and optional dates, all of which can be edited. Starting the sprint makes it active and sets its start date. When the sprint is completed, unfinished issues go to the backlog or to the next sprint, and the sprint's velocity is calculated automatically. Deleting a sprint is different: every issue in it returns to the backlog.

Day-to-day work is tracked on a Kanban board, where issues appear as cards in columns. The specification calls for dragging cards from one column to another and reordering them inside a column. Columns can carry WIP (work-in-progress) limits, with a visual warning. Quick filters narrow the cards by assignee, type or priority, and swimlanes group them by assignee, epic or priority. Support for multiple boards per project is marked as a future feature.

Epics sit above individual issues. An epic is a special issue type, and other issues are linked to it from the issue detail or in bulk. Its progress is derived from those child issues. Each epic has a color for visual identification, a place on the timeline in the roadmap view, and a summary panel showing aggregate stats.